`has_more` and `next_page` matter in the Claude Admin API's legacy reports, `GET /v1/organizations/usage_report/messages` and `GET /v1/organizations/cost_report`, because `limit` there counts time buckets. The default and maximum depend on bucket width: 7 and 31 for `1d`, 24 and 168 for `1h`, 60 and 1,440 for `1m`. Keep following `next_page` while `has_more` is true. Requests for successive pages can go quickly, but repeated polling should stay near once a minute.